A support engineer, Amara, wants a chat button in Anthropic's email-agent demo (claude-agent-sdk-demos repository) that handles a chosen message at a chosen urgency. She needs to declare which inputs the button accepts and limit urgency to a fixed list.

The demo's action-creator skill has action templates, the files behind these buttons, define their inputs with JSON Schema in `parameterSchema`. The schema has `type: "object"` and a `properties` map. Each parameter gets a `type` (string, number or boolean) and a `description`. A `default` is optional, and so is an `enum` list, which acts as a dropdown. The `required` array names the mandatory parameters.

```typescript
parameterSchema: {
  type: "object",
  properties: {
    emailId: { type: "string", description: "Email ID to process" },
    daysOld: { type: "number", description: "Number of days old", default: 30 },
    priority: {
      type: "string",
      description: "Priority level",
      enum: ["P0 - Critical", "P1 - High", "P2 - Medium", "P3 - Low"]
    }
  },
  required: ["emailId", "priority"]
}
```

The `enum` gives Amara her fixed list.